**I remember secrets in Claude Tag topping out at 8,192 bytes. Does that apply to a `gcp_service_account_key` credential too?**

That figure belongs to other fields: a `basic` credential's `password` and a header's `value`. For a `gcp_service_account_key` credential, the secret goes in `key`, which accepts up to 65,536 bytes. An `oauth2_jwt_bearer` credential's `private_key` shares that ceiling, and no credential field has a higher byte limit.

If `key` is larger than 65,536 bytes, the Claude Tag API (beta, Claude Enterprise organizations only) rejects the request with `400` and gives no error code. Measure the value in bytes before you send it, whether you're adding the credential to a Bundle or sending a replacement `key` in an update.